**Retrospective: a one-workspace pilot of Enterprise Frontier Safeguards**

*Summary.* Our team planned to try Enterprise Frontier Safeguards (EFS), which is in beta on Claude Platform, in a single workspace. We assumed that accepting the terms would touch only that workspace. It reached further.

*What we did.* Our Organization Admin opened the Programs page in the Claude Console (platform.claude.com/settings/programs) and clicked **Accept terms** on the **Enterprise Frontier Safeguards** card. Had the button been absent there, the fallback was to sign in to the Verification Portal (portal.anthropic.com), select the organization and click **Accept terms**.

*What we learned.*

1. The Compliance API switched on for the whole organization and began recording activity. It also switched on for a second eligible organization linked to our Verification Portal profile, although that organization had no part in the pilot. Any organization that we link later can get it too.
2. We looked for a way to disable the Compliance API and found none. In a Claude Console organization that has EFS, customers can't turn it off themselves.
3. The spread had a limit. Our Console organization sits under a parent organization, and the Compliance API doesn't spread to that parent or to the other organizations under it.
4. With access, workspaces configured to retain data may keep copies of API requests and responses, either in Anthropic-managed storage or in a customer's own bucket. Reconfiguring workspace or organization settings afterward leaves copies that were already kept in place.

*Action item.* Before any future acceptance, list the organizations linked to the portal profile and the workspaces configured to retain data.